Three timeouts were enough to widen a cost gap to $0.20 USD per session in Anthropic's triage test with 45-minute pauses. After each one the 5-minute prompt cache lapsed, so the next refresh had to write the prefix afresh. Counting the two sessions where this happened, the mean reached $0.73, and the 1-hour cache stayed cheaper by that $0.20. The timed-out calls were 3 of 886 `max_tokens: 0` keep-alive requests sent to Claude Fable 5.2, and no other pause schedule lost any.